During a code review, a maintainer sees a pull request to pyvar that changes how computed results are cached and recorded. She wants to check it against the pieces the storage layer is meant to have.

The pyvar-arch-storage skill, included in the Pyvar Arch Storage plugin on the Claude marketplace, names those pieces in its description. According to that description, pyvar's result storage includes a Redis result cache that is fail-open, SQLAlchemy async models, and an audit table called VaRJob. The skill is written as architecture notes for contributors to the codebase at github.com/fibtecltd/pyvar, so these three components give her a starting list: whether the change affects the fail-open Redis cache, the async SQLAlchemy models, or the VaRJob audit table.